# Worked example: one database request through Idira Secure AI Agents

This example follows a single request through Idira Secure AI Agents, the Palo Alto Networks plugin that the Claude marketplace titles "Secure AI Agents." The plugin secures AI agent access with identity-first controls. Its listing says that it links Claude to any MCP (Model Context Protocol) server and database over one governed path, named the Idira Identity Broker.

Suppose an analyst asks Claude a question that needs data from a company database. The plugin lists two tools, `list_database_targets` and `run_query`, and in this example Claude makes a request with `run_query`. Going by the listing's description, the request is handled as follows.

**Sign-in and credentials.** Idira takes care of sign-in and keeps the credentials, whether PAT (personal access token), OAuth or API key. The listing says that, as a result, neither Claude's configuration nor the analyst's laptop holds anything sensitive.

**Path.** The request reaches the database through the Idira Identity Broker.

**Identity.** It is tied both to the analyst, as the signed-in user, and to the agent.

**Policy.** A deny-by-default policy, one that refuses whatever has not been allowed, is applied to the request. The listing says this check reaches "down to the individual tool."

**Record.** The audit log receives an entry for the request.

A later request from the same analyst, for instance one using `list_database_targets`, would get the same treatment. The listing says that every request is tied to the user and agent, checked against policy and logged.